The `claude_chat_tags_updated` activity in the Compliance API's Activity Feed reports tag changes on Claude Enterprise chats by ID only. It lists the IDs of the tag keys that changed, which carry the prefix `tkey_`, and never includes a key's text or a tag's value. Reading the text takes a separate lookup: get the tag key by its ID with an Enterprise Admin API key that has the `read:project_tags` scope.